**Q: Do I have to type one exact phrase to get the interview-prep skill in Anthropic's human-resources plugin to kick in?**

No. The description of the interview-prep skill, found in the anthropics/knowledge-work-plugins repository on GitHub, names four trigger phrases: "interview plan for", "interview questions for", "how should we interview" and "scorecard for". It also says that the skill applies "when the user is preparing to interview candidates," a condition that goes beyond the listed wording. A request that begins "interview questions for" and names the role matches a trigger directly, while a request that shows you are getting ready to interview people falls under the broader condition.